Amara is extending a Go admin service so that it can show, edit and remove a single external key belonging to her organization on the Claude API. She modeled her code on the user profile methods and passed a params struct to every call. The compiler says that two of the calls have too many arguments.

In the Anthropic Go SDK (anthropic-sdk-go), three methods on `client.Organization.ExternalKeys` address /v1/organizations/external_keys/{external_key_id}. `Get` uses GET and `Delete` uses DELETE, and these two take only the context and the key's ID. `Update` uses POST and adds an `anthropic.OrganizationExternalKeyUpdateParams` body.

```go
key, err := client.Organization.ExternalKeys.Get(ctx, externalKeyID)
// body is an anthropic.OrganizationExternalKeyUpdateParams.
updated, err := client.Organization.ExternalKeys.Update(ctx, externalKeyID, body)
deleted, err := client.Organization.ExternalKeys.Delete(ctx, externalKeyID)
```

`Get` and `Update` return a `*anthropic.ExternalKey`. The result of `Delete` is a `*anthropic.OrganizationExternalKeyDeleteResponse`.